**Our security vendor says their scanner "already takes webhooks." Can I point Inference hooks at it as is?**

Only if it speaks the Inference hooks protocol. Inference hooks, a Claude Enterprise feature, define a request schema and a verdict schema. The endpoint on the other end, called the AI security server, is what gets built when someone develops an Inference hooks integration, and it must read requests in the first schema and reply in the second with allow or deny. Accepting generic webhooks isn't the test.

The host also has requirements: an `https://` URL on port 443, publicly routable, reachable without redirects. Reverse-tunnel hosts such as ngrok are blocked. Ask the vendor whether their server implements both schemas before you connect it.